A ski-rental chain has two Claude API services and one afternoon to decide which needs rework after hearing that edited history can break requests. The deciding question is the model each service calls. The prefix check, which tests whether the content before a thinking block has changed, runs on every request that sends thinking blocks back to a model with preserved thinking. Those models are Claude Fable 5.2 and 5.1, Claude Mythos 5.2 and 5.1, Claude Opus 5.6 and 5.5, Claude Sonnet 5.6 and 5.5, and Claude Haiku 5.5.

The chain's boot-fitting chat calls Claude Haiku 5.5 and replays thinking blocks each turn, so each of those requests is checked and its code needs review. The stock-report service calls none of the listed models, so it has nothing to change for this check.